"Chat and Cowork unified" is a reporting line in Claude Enterprise usage data. Once a member has unified Claude, the experience that brings chat and Claude Cowork together on web, desktop, and mobile, most of that member's chat and Cowork usage is reported on this line. The way usage is counted and billed does not change. An admin comparing spend before and after the move should keep the new line in mind.